Heavy use of dynamic workflows (beta), where an agent-written script starts many agents in the background, calls for 4 vCPUs and 8 GiB of memory per self-hosted Claude Managed Agents server once runs often approach 128 workflow agents at once. Add 1 GiB if you use the Files API. How you supply those resources follows from the deployment type. A team on Docker Compose provides a host of that size. A team on Kubernetes opens the server values file, finds `server.resources`, and sets `requests.cpu` and `limits.memory` there.